An analyst at a news-monitoring startup wrote a script that sums every token count in each Claude API response and multiplies by model prices. Her estimate keeps coming out higher than the real charges, and the gap shows up on requests where the first model refused.

Those requests use server-side fallback (beta, header `server-side-fallback-2026-07-01`), which retries a refused request on another model. A declined attempt reports its tokens in `usage.iterations`, the per-attempt record, whether or not it is billed. Seeing `input_tokens` on such an entry therefore doesn't prove a charge.

Her script needs the refusal category, which is in `trigger.category` on the `fallback` block that follows the declined attempt. An attempt that declined before any output is billed only in the billed categories, so the script compares the category against those. An attempt that declined partway through its output is billed.